Caching health is the first item examined in an eval-driven cost-reduction search, the procedure that uses a quality eval to lower what a Claude app costs at equal-or-better quality. It is numbered Step 0 because it comes before every lever. The search does not tune prompt caching the way it tunes model or effort, since caching is treated as configuration. Its health still gates the accuracy of each cost measurement taken afterward, so a developer confirms that the cache works before trusting any figure.